After years of answering the same routine questions at a bank's call center, a support agent wonders what her job would look like if software took over those messages.

Dimitri Masin of Gradient Labs, a company that builds Claude-powered support for financial institutions, described his vision in Anthropic's case study: "AI handles the repetitive and often tedious aspects of customer support, freeing human agents to focus on more complex issues and providing exceptional, above-and-beyond service, similar to the early days of Monzo." Masin had been at Monzo with Neal Lathia and Danai Antoniou. In the future that Gradient Labs envisions, AI takes the repetitive tasks and human agents concentrate on complex, relationship-building work. This is the company's vision for customer support rather than a measured result.